# Anatomy of Claude apps gateway on Google Cloud

Claude apps gateway sits between Claude Code clients and a model provider. Clients connect to it over HTTPS, it signs users in through OpenID Connect (OIDC), and it forwards model requests to an upstream. Anthropic's Google Cloud example uses Google Cloud's Agent Platform as that upstream and runs the gateway on either Cloud Run or GKE. The example shows how the pieces fit together on customer-managed infrastructure. It is meant to be adapted to your environment and is not a supported production deployment.

Six parts make up the deployment:

- **Compute:** a Cloud Run service or a GKE Deployment runs the gateway container.
- **Image storage:** an Artifact Registry repository holds the gateway image, which is pulled at deploy.
- **Store:** a Cloud SQL for PostgreSQL instance with a private IP only keeps session state.
- **Secrets:** Secret Manager holds `gateway.yaml`, the JWT signing key, the OIDC client secret, and the Postgres URL.
- **Service account:** a dedicated account lets the gateway call Agent Platform.
- **HTTPS front end:** you supply this part yourself.

Two identities are involved. Developers authenticate against an identity provider, and the example picks Google Workspace. Any OIDC-compliant provider can replace it, and the only part of `gateway.yaml` that changes is the `oidc` block.

The gateway itself authenticates as its service account, which is granted `roles/aiplatform.user`. Cloud Run attaches that account directly, while GKE binds it through Workload Identity. In addition to granting the role, you enable the Claude models for the project in Model Garden.